**What triggers the need for `user-profiles-billing-2026-10-01`?**

*Is it the profile header, the customer token, or something else? Short answer, please.*

Sending `billing_policy` is the trigger. In linked billing, the beta feature that lets your app bill a customer's Claude organization for Claude API requests, every request that includes `billing_policy` must carry the `user-profiles-billing-2026-10-01` beta header, and no other request needs it. If a request sends `billing_policy` without the header, the Claude API answers with a `400 invalid_request_error` that has no error code. Add the beta header and send it again. Several other linked billing mistakes produce the same codeless 400, such as an invalid field in `billing_policy`, so keep looking if the header is already present.